Blocking only some kinds of cloud call leaves a gap: a call of an allowed type can lead to access that a different type would have blocked. That is why `all` is the preferred value for the best-effort blocks of the self-hosted Agent Proxy for Claude Code. The alternative is naming types from `secrets`, `credentials`, `compute`, `storage`, and `read-only`, separated by commas. An unrecognized value, such as a misspelled type, keeps the proxy from starting. Either form goes in the environment variable `SELF_HOSTED_AGENT_PROXY_BLOCK_DANGEROUS_CLOUD_CALLS`.